Data engineers and database practitioners whose work runs on Google Cloud have a plugin aimed at them in the Claude marketplace on claude.com. What it supplies is a specialized suite of skills for data work on that platform, used through natural language prompts in a coding agent. The plugin is listed under the name Data Agent Kit Starter Pack.